**Matching a removal to a row in an inventory**

At a travel agency, Fatima keeps a database table listing every stored login the company's agents use. After her script removes a batch of them, she wants to mark the right rows as gone by reading each reply.

The Claude API's beta Delete a Credential endpoint answers with a `BetaManagedAgentsDeletedCredential` object. Its `vault_credential_id` field is a string holding the unique ID of the credential that was deleted from the vault. These IDs take the form `vcrd_...`, for example:

```json
"vault_credential_id": "vcrd_011CZkZEMt8gZan2iYPQfSkw"
```

Fatima stores credential IDs in a text column, reads `vault_credential_id` from each reply to `DELETE /v1/vaults/{vault_id}/credentials/{credential_id}`, and updates the row with that value. She leaves the deprecated `id` field alone.